A free music school wants new backers for its instrument-lending program. Its director, Elias, has tried general searches, and the results keep turning up foundations that already give to the school.

With the `/funder-and-grant-research` skill in Claude for Nonprofits, used in Claude Cowork, Elias supplies three things: a description of the program he is raising money for, the types of funders or funding opportunities he wants, and his list of current funders. That last list lets Claude skip existing supporters. He could ask:

"Can you find funders that fit our instrument-lending program, and skip anyone who already funds us? I want a short list so I can decide who to approach first."

The result can be a short list of prospective funders with the strongest fit first, which he checks against each funder's website before acting.